`provider_config.region` sets the location of the bucket when you register a Google Cloud External Storage, Anthropic's record of a bucket for customer-owned storage in Enterprise Frontier Safeguards (beta). The Admin API expects one supported region here; dual-regions and multi-regions aren't accepted. You can see the supported choices in the Claude Console's **Connect storage** dialog. When registration fails and `error.details.error_code` is `unsupported_region`, switch to `us-east5` or another region from that dialog.

```json
"region": "us-east5"
```